`session_store_flush` is a `ClaudeAgentOptions` setting, added in version 0.1.73 of the Claude Agent SDK for Python, with two values: `"batched"` and `"eager"`. Under `"eager"`, the transcript mirror, which copies transcript frames to a `SessionStore` adapter, delivers them to `SessionStore.append()` in near-real-time instead of waiting for the end-of-turn flush. This enables live-tailing UIs, cross-process resume and crash durability.

```python
options = ClaudeAgentOptions(session_store_flush="eager")
```